**Taking actions off the menu**

Noor's agent collects public recipe pages for a meal-planning app. It has no use for uploading files or running scripts on a page, so she added a line to the prompt telling it to ignore those actions.

The browser toolset in the beta Claude Messages API (`POST /v1/messages`) handles this in the tool declaration. When a request includes a `tools[]` entry of type `browser_toolset_20260801`, the model is served the browser family's tool, and any members disabled through `configs` are removed from that tool's schema. A member is one action in the family, and `configs` is the entry's optional object of overrides keyed by member name.

Noor disables the two members in the overrides under the `file_upload` and `javascript_exec` keys. The schema the model receives then lacks both, while members she leaves out of `configs`, such as `get_page_text`, keep their defaults.